Billing at 1.25x or 2x the regular input price applies to one of the four token counts in a Claude API cost calculation. The lower figure covers the 5-minute cache duration, and the higher one covers the 1-hour duration. Those tokens are prompt cache writes, which cost more than ordinary input under either duration. When computing a cost-per-task baseline, fetch both multipliers from the pricing page along with the per-model rates, since memory is no substitute for the published values.